In a run that the Claude Code Migration Kit calls Run 3, a file shipped with a PORT STATUS trailer claiming todos=1 while grep counted 2. The kit treats the trailer as a claim and the grep result as the receipt. Any fixer that writes a file during the survey build step must therefore run `grep -c 'TODO(port)' <file>` and confirm that the number matches the trailer's `todos=` value, recounting mechanically and not narrating a figure. Anthropic's prompt `prompts/05-survey-build.md` calls this the fixer post-write check.